**About 50 actions: when pruning alone stops being enough**

Roughly 50 actions is the dividing line Anthropic gives for context management in Claude computer use agents. Below it, simply discarding older screenshots is acceptable. Past it, compaction (summarizing the conversation) should be added, because whatever was discarded cannot be recovered, and that includes the initial instructions, earlier attempts and the agent's position in the task. "Best practices for computer and browser use with Claude" (May 13, 2026) names this loss as the one real limitation of the rolling buffer approach.